**Q: I'd love to have Claude produce spreadsheets and slide decks through our AWS account. Do I need to install or configure something for that on Claude Platform on AWS?**

The feature you want is Agent Skills, and the pre-built ones need no extra setup on Claude Platform on AWS. They cover PowerPoint, Excel, Word and PDF, so both slides and spreadsheets are included. You select Skills with the `container.skills` parameter, which is the same parameter that the first-party Claude API uses. Custom Skills are supported too and go through `container.skills` in the same way, so there is no AWS-specific parameter to learn for either kind.